**Store a checkpoint now, challenge the log with it later**

To hold the beta Access Transparency transparency log to an earlier state, you first need an exact copy of a checkpoint that passed verification, which `axt-verify` produces with `--save FILE`. Later you hand that copy back and require proof that the current log extends it. The flag for this second step depends on the signing key. Use `--from FILE` ordinarily, and switch to `--from-trusted` if the key behind the stored checkpoint has been rotated out in the meantime.